**Writing the trust policy for a Claude Tag AWS role**

A trust policy that checks only the audience is too broad for an IAM role that Claude reaches through Claude Tag's federated agent access. Add a condition on the identity token's `sub` (subject) claim alongside the audience condition. The second check matters because all organizations share one audience value for federated AWS roles, and that token audience is `sts.amazonaws.com`.